**Connecting Claude to Sketch designs**

Someone who wants Claude to look through their designs, put their documents in order, write code or export assets from Sketch can do so through a connection to the MCP server that Sketch runs locally. The Claude marketplace carries this connection under the name Sketch, and its address is claude.com/marketplace/plugins/sketch. Those four tasks are the ones its summary names, though the summary says there are others.